Turning a key off is no way to stop the clock on data stored in Claude. Picture a key that stays disabled for a week and is then re-enabled: access to the protected data returns, yet retention periods ran through the whole week. This is one of two limits on re-enabling a customer-managed encryption key (CMEK). The other is that requests that failed while the key was disabled aren't retried.